A resumed subagent run in Claude Code carries two things over from the original run. It keeps the tool set from where the subagent first ran, and it can keep reading the prompt cache that the original run warmed. A run is resumed when Claude sends an existing subagent a message through the `SendMessage` tool instead of launching a new instance.